Before asking Claude to draft a deal approval paper, a first-year analyst wants a checklist of the materials to pull together. The ic-memo skill in Anthropic's `anthropics/financial-services` repository, which drafts investment committee memos for private equity deals, tells Claude to collect eight inputs:

- Company overview and business description
- Industry/market context
- Historical financials (3-5 years)
- Management assessment
- Deal terms (price, structure, financing)
- Due diligence findings (commercial, financial, legal, operational)
- Value creation plan / 100-day plan
- Returns analysis (base, upside, downside)

These can come from the user or from prior analysis in the session. If the analyst has already worked through the returns scenarios earlier in the same session, the skill allows that work to serve as an input.